`NewDocumentBlock` accepts any document source type, since the Anthropic Go SDK defines it as a generic helper. The struct passed in tells the Claude API where the content comes from: `Base64PDFSourceParam` for a base64-encoded PDF, `URLPDFSourceParam` for a PDF given by URL, and `PlainTextSourceParam` for plain text.

```go
anthropic.NewDocumentBlock(anthropic.Base64PDFSourceParam{Data: b64})
anthropic.NewDocumentBlock(anthropic.URLPDFSourceParam{URL: "https://..."})
anthropic.NewDocumentBlock(anthropic.PlainTextSourceParam{Data: "..."})
```

In the first call, `b64` is a base64 string of the PDF.